Imagine two scripts that edit the same Claude Managed Agents agent. One wants its update rejected on a version mismatch, and the other wants its update to go through no matter what. Since July 22, 2026, both are supported. The first gets optimistic concurrency, with a 409 error on mismatch, and the second gets an unconditional update. The difference is whether the request supplies or omits the optional `version` field.